# FAQ for finance and open-source reviewers: Claude Platform, October 2026

**Our engineers want Claude Models on Google Cloud (Anthropic managed). Who bills us?**
Google Cloud Marketplace handles billing. The offering launched on October 22, 2026. It is the Claude API operated by Anthropic and reached through your Google Cloud project.

**Who decides which staff can use it?**
Access is controlled with Google Cloud IAM.

**The team mentioned fast mode. Was it offered there?**
Yes. Fast mode was available for Claude Opus 5.5 on this offering as of October 22, 2026.

**For our Claude Console organization, can spend be broken down for chargeback?**
The Usage and Cost Analytics API, launched in beta on October 29, 2026, reported cost through `/v1/organizations/analytics/cost` and token usage through `/v1/organizations/analytics/usage`. It covered Claude Console and Claude Enterprise organizations. Grouping by workspace suits a company that gives each department its own workspace. Grouping by the user or service account behind each request gives a finer split. Model and API key were also among the dimensions, and any of these can filter results as well as group them.

**Our license scanner flagged the Claude client libraries. What changed?**
The client SDK and `ant` CLI versions released on October 21, 2026 were licensed under Apache 2.0 instead of the MIT License. Python SDK 2.0.0, TypeScript SDK 1.0.0 and `ant` CLI 2.0.0 are examples. A project that upgraded to one of these versions needs its license record changed from MIT to Apache 2.0.